**Am I right that no model before Claude Opus 5.5 had spotted the timestamp problem in Optiver's eval?**

That matches what Optiver reported. The pitfall is rounding caused by converting nanosecond timestamps to floating-point types in the trading firm's market-data evaluation. Rohan Mirchandani, Senior AI Engineer at Optiver, said: "We knew that it was a specific item that no prior model had picked up on during any eval, so it was interesting and exciting to see a model find it and handle it correctly." It had been one of the last things models consistently failed in Optiver's analysis eval. Once Opus 5.5 handled it, that benchmark was near saturation, meaning little was left for models to fail, and Optiver planned to build a harder eval in the same domain.